**Where Claude Code completes, renews, and ends an organization sign-in**

A developer's sign-in from Claude Code in the terminal to an Enterprise Admin Console organization has to be finished, later renewed, and eventually ended. Each of those steps is an exchange between the terminal and Anthropic, separate from the model requests that go to the organization's provider or gateway. In all three steps, Claude Code transmits the tokens that belong to the sign-in itself, and their destination is `platform.claude.com`.